Dana, an administrator at a market research agency, changed which role the analysts' directory group should receive in Claude and saved her change. The next morning the analysts who were already in the organization still had their old role.

This is expected behavior in Claude Enterprise. With SCIM provisioning, the Enterprise plan feature that syncs members and groups from an identity provider, group mappings set members' roles and seat tiers. Updating seat provisioning or seat roles through those mappings does not resync existing members automatically. A manual sync is what applies the changes. After saving a new mapping, Dana clicks "Sync," found at Organization settings > Organization and access under User provisioning, and roles and seat tiers are recomputed for existing members. The admin console shows a preview of how many members will be added, removed, or modified before anything applies.